How much text can a subtitle-translation studio push through each minute? Its developer is sizing a job queue and assumes that Claude Haiku 5.5 allows more tokens per minute than Claude Opus 5.6.

On the Claude API, the standard token rate limits are the same for every Opus, Sonnet, and Haiku group: Opus 5.6/5.5, Opus 5, Opus 4.x, Sonnet 5.6/5.5, Sonnet 5, Sonnet 4.6, Haiku 5.5, and Haiku 4.5. The usage tier sets the numbers for input tokens per minute (ITPM) and output tokens per minute (OTPM):

| Tier | ITPM | OTPM |
| --- | --- | --- |
| Start | 2,000,000 | 400,000 |
| Build | 5,000,000 | 1,000,000 |
| Scale | 10,000,000 | 2,000,000 |

Each group has its own allowance at these sizes. On the Build tier, the studio's queue should stay within 1,000,000 generated tokens per minute per group. These are maximums, not guaranteed minimums.